**I assumed Managed Agents would quietly ignore `inference_geo` when a model can't use it. My request failed with a 400 after I added it. What happened?**

The field isn't ignored. In Claude Managed Agents (beta), `inference_geo` is the setting in an agent's `model` object that pins inference to `"us"` or `"global"`, and not every model supports it. When you set it on a model that lacks support, the API answers with a 400 error.

If adding that field is the only thing that changed, check whether the model named in `id` supports `inference_geo`. You can switch to a model that does, or drop the field. Without the field, every model request uses the workspace's default inference geo as it stands when the request is served.